Everyone who follows the Slack × Claude Managed Agents quickstart creates their own resources, namely an agent and an environment. For that reason the anthropics/claude-quickstarts repository ignores the file that stores their IDs. A developer working in a project of their own is advised by the quickstart's README to commit it instead. The file in question, written by the `ant` CLI command `ant apply`, is `claude-lock.json`.